**Workload Identity Federation on a Claude apps gateway upstream**

Workload Identity Federation lets a `provider: anthropic` upstream in the Claude apps gateway authenticate without a static key or bearer. Setup has two steps. First, create a federation rule. Second, mount your workload's OIDC JWT as a file, for example a Kubernetes projected service-account token or a CI platform's id-token. The gateway then exchanges that JWT for a short-lived bearer and refreshes the bearer automatically.